Missed bugs and false alarms can both come from a test environment that differs from production. If the sandbox leaves out a queue or a datastore that the real system depends on, bugs that may exist in production can go under-reported. If it omits a defense like an auth gateway or a WAF (web application firewall), the scanning model reports findings that production already mitigates and that are therefore unexploitable. For these reasons Anthropic's May 2026 guide to scanning with Claude Opus, "Using LLMs to secure source code," calls for sandboxes faithful enough to production.